**`ema_issuer:manage`**

`ema_issuer:manage` is the scope that a connector's authorization server supports for express admin setup, the flow in which an administrator registers a trusted issuer from Claude under Enterprise Managed Auth (Team and Enterprise plans). It allows turning on Enterprise Managed Auth and setting the trusted issuer for one workspace, the customer's tenant. When the scope appears in `scopes_supported` in the authorization server metadata, Claude shows the **Connect** button. A developer who would rather not advertise it can email `mcp-review@anthropic.com` to have the listing marked instead.